**Paying again and again for an unchanged system prompt**

A support bot that includes the same 50KB product manual in `system` on every call is sending identical context repeatedly, and the Claude API has a tool for that pattern: prompt caching. Expect the opening call to cost the full amount. Later calls pay less for the manual once it is cached, while each customer's new question lies outside the cached part and is not discounted. How much less depends on the model in use, since cache-read pricing varies between models.